Before raising a delicate subject, an advisor covering for a colleague wants proof that the client really sounded uneasy about a coming move. The `/pre-meeting` skill in Anthropic's Claude for Financial Advisors plugin requires a citation for every entry in the prep document's Relationship Signals section, so he can check.

For a signal sourced from the meeting-intelligence tool (for example Zocks), Claude gives the meeting date, plus the meeting ID if one was returned. For a signal sourced from the CRM, Claude gives the field name, for example "per CRM notes field". The skill's rule for anything else is short: "A signal with no source behind it doesn't go in the doc." An impression that Claude cannot tie to one of those sources is left out.